Before writing code that shows a Claude model a token allowance so that it paces its own spending, confirm that the chosen model supports the capability, because some current Claude models do not. Plan for streaming too, which the feature requires, and note that it has beta status. These three conditions, namely limited model support, streaming and beta, apply to task budgets on the Claude API, the advisory budget control used to reduce cost per task.